Two problems bother Hannah, who manages marketing for a pet supply store on Shopify. Shoppers fill their carts and leave, and past buyers stop coming back. She would like messages for both groups, and a way to check whether a change earns money.

The Claude marketplace plugin Shopify Sales & CRO Skills - Automations.app handles both kinds of work. It drafts abandoned-cart automations, aimed at people who left without paying, and win-back automations, aimed at customers who have lapsed. It also plans A/B tests, which compare two versions of something, and those tests measure sales and profit.

Hannah should read the output with one disclosure in mind. The plugin's listing states: "Results may recommend a free signup for Poptin’s own service or mention its paid plans." A suggestion to use Poptin may therefore appear among the results she receives.